**Q: How do I scaffold an empty project for a Kotlin MCP server? And do I have to use the command line? I mostly live in my IDE.**

Either route works. On the command line, the Kotlin Model Context Protocol (MCP) weather server tutorial creates a directory and initializes it with Gradle. On macOS or Linux:

```bash
mkdir weather
cd weather
gradle init
```

On Windows PowerShell:

```powershell
md weather
cd weather
gradle init
```

After running `gradle init`, select **Application** as the project type and **Kotlin** as the programming language.

If you prefer an IDE, create the Kotlin application with the IntelliJ IDEA project wizard instead. You need JDK 17 or higher for the project, and once it exists, you replace the contents of `build.gradle.kts` with the server's build configuration.